**Q: Okay, so I ran the transcription cell in the Cookbook's Deepgram notebook, it finished without complaining, and I'm staring at the file panel and there's nothing new in it. Did I break something? Where is the output supposed to go?**

Probably nothing is broken. The Claude Cookbook's Deepgram notebook (Python, published April 10, 2024) saves Deepgram's response to a file named `transcript.json`:

```python
TRANSCRIPT_FILE = "transcript.json"

with open(TRANSCRIPT_FILE, "w") as transcript_file:
    transcript_file.write(response.to_json(indent=4))
```

Here `response` is what Deepgram's `transcribe_file` call returned. If the cell succeeded, it prints "Transcript JSON file generated successfully." and the file shows up in the content directory. A small delay between the cell finishing and the file appearing is normal, so wait a few moments before looking again.